Claude's memory is a set of separate entries, each filed under a category. Anthropic introduced this structure in place of the earlier design, in which memory was one summary written once a day. In the Claude Settings dialog with Memory selected, entries appear sorted under category names such as Habits and People, so each thing Claude remembers is kept as its own item.